The judge is an agent at the health insurer Curative that runs on Claude Haiku. It reads every communication from Gwen, Curative's provider-contracting agent, before the message is sent. When the judge blocks a message, the message returns to Gwen with the reason attached, so Gwen can rewrite it and try again. Curative introduced the judge after Gwen copied providers on internal notes about how high it could go.